**Does the idle after my own interrupt count as completion?**

*I interrupt a Managed Agents session that uses workflows, it goes idle, and my code marks the job finished. Is that safe?*

No. In Claude Managed Agents (beta), an idle that your own request caused, with an interrupt as the typical example, doesn't show that the agent has read a dynamic workflow run's ending notice (the off-stream message the server sends it when a run ends).

Check whether a run has ended since the last idle that counted. If one has, wait for the next idle. After an interrupt, the rule is tighter: count only an idle that comes after your next `user.message` or `user.define_outcome`. If no run ended in that window, handle the idle like any other one.